Someone who wants Claude to work with cryptocurrency market data, smart-money activity, news and their own portfolio information can find a plugin covering those four subjects in the Claude marketplace. Its name is OKX-Global-ATK-Simple, it draws on the OKX exchange, and it can be added to Claude from its marketplace page.